**Q: I think the tax part of the estate brief defaults to the latest filed return, but I can name another year if I want. Do I have that correct?**

Yes. In the estate-and-tax-brief skill of Anthropic's Claude for Financial Advisors plugin, the tax look-back read is time-bounded. The read is dispatched to an extractor, a subagent that pulls data from one system and returns it in a set schema. The dispatch tells that extractor the window as well as the schema: the household's most recent filed tax year, and that same year for the tax constants, such as the federal and state bracket tables. If the advisor named a year, Claude is told to hand over that year instead.